**"Bound to a different conversation" error, but I never edited a message**

*Claude Sonnet 5.6, Messages API. System prompt and user turns are untouched. What else triggers this 400?*

The error means that the system prompt, tools, or messages preceding a returned thinking block have changed. Two less obvious causes can fail that check on Claude Sonnet 5.6. One is leaving an empty thinking block out of the history, for example with a filter that strips empty blocks. The other is a change in an MCP server's tool list.

Migration work can trip it as well. If a fix changes your tools, such as removing `nullable` from a strict tool's schema or moving to `computer_toolset_20260801`, apply that fix in new conversations rather than ones already in progress.